**An alert that fires on "consumed exceeds cap"**

Monitoring code that treats any spend above the cap as a fault will raise false alarms on Claude Managed Agents (beta) sessions. The model request that pushes a session over its ceiling is allowed to complete, so a session idle at `budget_reached` normally reports consumption at or a fraction beyond `max_list_cost`. Both numbers come from the session object: the cap from `budget`, and consumption at public list rates from `usage.list_cost` (spelled `Usage.ListCost` in Go and C#, `usage.listCost` in PHP and Java).